Admins is a page under Settings in the tenant view of the Claude for Government web portal. It lists the tenant administrators, the people who manage the agency's tenant, meaning its whole deployment with all of its organizations. A tenant should keep no fewer than two tenant administrators on this list.